"Who do we ask for more capacity?" The question comes from the product manager of a résumé-feedback service that has just signed three universities. The service runs on Claude in Microsoft Foundry, already retries failed calls with growing waits, and still sees `429 Too Many Requests` during most weekday afternoons. Traffic is expected to triple by graduation season.

The `429` status means that the service has exceeded its rate limit. Retrying with exponential backoff is the right response inside the application, and the team keeps it. To raise the limit itself, customers of Claude in Microsoft Foundry request a rate limit increase through the Azure portal or through Azure support.

Azure Monitor tracks API usage and error rates, so the team can look up its afternoon volume and failures there before filing the request.